When a member should attest and clear attestations on the Security posture page in claude.ai without being able to switch the page off, the fitting custom role setting is **Can manage**. When the member should only look at the page, with no attesting, clearing, or switching, choose **Can view**. Both options are found on the **Admin permissions** tab, in the **Security posture** row, and neither includes control over whether the page is on.